**Six banking tools for Claude**

Six tools appear under the Tools heading of one banking connector's page in the Claude marketplace. Two have accounts in their names, `accounts_list` and `external_accounts_list`. Two more refer to transfers and transactions, `scheduled_transfers_list` and `transactions_list`. The remaining pair is `documents_list` and `products_list`. This set belongs to the Grasshopper Bank connector, the MCP server that connects Claude to the banking data of Grasshopper Bank customers.